Olu adds a few vendor headers to a fresh Visual Studio project and the compiler fails at once, complaining about types it cannot find. He suspects his own setup and starts rechecking include paths.

The zoom-meeting-sdk-windows skill, which is part of the partner-built Zoom plugin in Anthropic's knowledge-work-plugins GitHub repository, says the fault may not be his. According to the skill, the Zoom Windows Meeting SDK headers have dependency bugs that cause build errors.

Its Build Errors Guide, at `troubleshooting/build-errors.md`, covers four things: the required include order, a fix for missing `<cstdint>`, a fix for missing `AudioType`, and a fix for missing `YUVRawDataI420`. For other build failures, the skill sends developers to its Interface Methods reference for abstract class errors and to its Common Issues page for linker errors.